**`anthropic-storage-<organization ID>` and `anthropic-storage-<RoleDigest>`**

`anthropic-storage-<organization ID>` names the CloudFormation stack in a setup with fixed role names; otherwise the stack is `anthropic-storage-<RoleDigest>`. Your deploy command contains the name. Deleting this stack, as the last step of retiring the bucket, removes Anthropic's access to an Amazon S3 bucket used for Enterprise Frontier Safeguards (beta, Claude Platform) while keeping the bucket and its key. A fresh deployment of the template won't bring access back, so contact your Anthropic account team before you select that bucket for a workspace again.